**Q: Do I need two round trips to the Claude Messages API, one to search the web and one to read a hit? And is the usage cap shared?**

One request is enough. List the web search tool and the web fetch tool together in `tools`. The cap isn't shared, because each tool definition carries its own `max_uses`. In the Python SDK:

```python
client = anthropic.Anthropic()

response = client.messages.create(
    model="claude-opus-5-6",
    max_tokens=4096,
    messages=[
        {
            "role": "user",
            "content": "Find recent articles about battery recycling and analyze the most relevant one in detail",
        }
    ],
    tools=[
        {"type": "web_search_20250305", "name": "web_search", "max_uses": 3},
        {
            "type": "web_fetch_20250910",
            "name": "web_fetch",
            "max_uses": 5,
            "citations": {"enabled": True},
        },
    ],
)
print(response)
```

This gives `claude-opus-5-6` a limit of 3 on search and a separate limit of 5 on fetch. The `citations` setting is turned on in the web fetch definition.